Last year a public library's developer lost a resource when a colleague removed its block, taking the `lifecycle { prevent_destroy = true }` line along with it. She now manages the workspace for a catalogue assistant and wants a guard that survives that mistake.

The Anthropic Terraform provider's `deletion_protection` argument, `true` by default on resources such as `anthropic_workspace`, does survive it. The provider reads the setting from Terraform state, so the protection still holds after the resource block is deleted, and the plan fails with nothing destroyed.

Reading from state has a second effect: a single apply cannot both switch protection off and destroy the resource. A deliberate removal takes two steps. First she keeps the block, adds the line below and applies. Then she deletes the block and applies again, or runs `terraform destroy`.

```hcl
deletion_protection = false
```